**Where in the Anthropic Python SDK do I read or change the data controls on a Google project, and what identifies the project?**

They sit several levels down in the beta organization namespace, at `client.beta.organization.providers.google.projects.data_controls`. The project is identified by `project_number`, which both methods take as their first argument.

Reading is done with `retrieve(project_number)`, a GET request to /v1/organizations/providers/google/projects/{project_number}/data_controls. Changing them is done with `update(project_number, **params)`, which sends POST to the same path. Whichever you call, the result is a `BetaGoogleManagedProjectDataControls` object.

```python
controls = client.beta.organization.providers.google.projects.data_controls.retrieve(
    project_number
)
```